**Q: My Python Agent SDK callback got a request with `auto_mode_unchecked` set to `True`. What should the app do, and can I save the approval as a rule?**

That flag on `ToolPermissionContext` means Claude Code is asking your app in place of auto mode's safety check. It requires Python Agent SDK 0.2.194 or later. Show a person the `decision_reason` text, and tell them that auto mode didn't check the call.

You can't save the approval this way. A `PermissionResultAllow` covers only that one call, and Claude Code drops any `updated_permissions` you return.

```python
# Inside can_use_tool; ask_person is your own UI function
if context.auto_mode_unchecked:
    ok = await ask_person(context.decision_reason, "Auto mode didn't check this call.")
    return PermissionResultAllow() if ok else PermissionResultDeny(message="Declined")
```